**Questions and answers: working with agents in Claude Code 2.1.317**

Claude Code can run subagents, teammates and background agents beside the main conversation, and the Agent SDK lets developers attach hook callbacks to an agent's actions. Release 2.1.317 changed three behaviors in this area.

**What happens when an Agent SDK hook callback fails?**
That depends on a new option. With `onFailure: "block"`, a failing callback blocks the action. The option exists so that the action is not allowed to run when its callback has failed.

**Which effort level does a subagent use when its model differs from the main conversation's?**
It uses the effort level saved for its own model, or that model's default. Before 2.1.317, it took the session's effort level.

**Does that rule cover teammates?**
Yes. The change applies to subagents and teammates alike, on the condition that they run on a different model from the main conversation.

**Why does a message to a busy background agent arrive earlier than it used to?**
SendMessage, the tool that carries such messages, changed in 2.1.317. When the receiving background agent has a command running, that command moves to the background.

**Is the agent's command stopped so that the message can be delivered?**
No. The command is moved to the background without being stopped.